**How long does Claude Code wait when it clones a plugin marketplace? Mine dies after about two minutes.**

Two minutes is the default limit. Claude Code allows 120 seconds to clone a marketplace, which is the catalog it installs plugins from, and the same 120 seconds applies when it re-clones a marketplace in order to update it. So both adding and updating can hit the limit. A clone that runs past it fails with `Git clone timed out after 120s`, and the message is followed by a hint to set the environment variable `CLAUDE_CODE_PLUGIN_GIT_TIMEOUT_MS`. That variable raises the limit and takes its value in milliseconds.